**Relevance signals that don't match**

Relevance signals are the patterns in a plugin's `marketplace.json` entry that Claude Code tests against the current session to decide whether to suggest the plugin. While none of them match, Claude Code treats the plugin like an ordinary listing. It stays in its normal position in the `/plugin` Discover list rather than being pinned to the top, and it doesn't appear as a spinner tip, the install message shown below the spinner while Claude responds.